Seeing **Beta token** on the page of an MCP tunnel you already have in claude.ai changes where a Claude Enterprise certificate authority (CA) replacement begins. The same is true of a **Beta** badge, or of a page with no **Connect tokens** section. Each sign marks the tunnel as a research preview tunnel, so the guidance titled "Upgrading from research preview" is what to read before you pick a replacement procedure.